**My Managed Agents session calls other agents. Is there a webhook for when one of them starts, or when it's waiting on something?**

Yes, Claude Managed Agents (beta) has thread events for multiagent sessions. `session.thread_created` fires when a new multiagent thread opens. That happens in two cases: an additional agent, called by the agent that the session runs, is starting work, or the session's advisor is being consulted. `session.thread_idled` fires when an agent in a multiagent interaction is waiting for input.

Workflow runs are covered as well. Both events, along with the third thread event, `session.thread_terminated`, fire for each thread of a workflow run.